**Search settings versus code edits**

A measured latency search, which weighs speed changes to a Claude API workload on an eval, separates trial settings from edits. While it runs, every setting being tried is held in the test runner or behind a flag. Afterward, only the changes in the chosen result are written as edits, uncommitted and one change at a time. Where the user is away, each change becomes its own patch file. A commit happens only when the user says so.